Google login and an emailed login link are the two ways to authenticate again after logging out of all active Claude sessions. Because that logout signs your Claude account out on every device where it was logged in, each device needs a new sign-in before it regains access. Use either Google login or the login link sent to your email address.